On your first run for an organization, the Compliance API's daily Security posture check has you store certain placeholders (stand-ins for missing activities) at once and with no review. On later runs you read the Activity Feed again, and you store and flag the placeholder only when nothing has arrived within 15 days, which is the daily re-read's reach. This handling covers an `attestation` in the response with no stored activity, or only ones older than `attested_at` (row 10), and a `failed` status with `null` `current_value` and no stored `control_failed` attestation (row 11).